`client.beta.organization` is the part of the Anthropic Python SDK that wraps the Admin API, the set of REST endpoints under `/v1/organizations` for managing a Claude Console organization. It first shipped in `anthropic` 1.1.0, so code that uses it needs `anthropic>=1.1.0`. The Claude Cookbook notebook on the Admin API, published August 26, 2026, additionally listed Python 3.11+ as a prerequisite and installed its packages with this notebook command:

```python
%pip install -U "anthropic>=1.1.0" python-dotenv
```